# Comparing two strict tool patterns: a single validated call and a multistep agent

Two common Python patterns use strict tool use, the Claude API option that makes tool inputs follow a JSON Schema. Both call `client.messages.create`, for example with `model="claude-opus-5-6"`, and they differ in what goes into `tools`.

**Pattern A: validated inputs for one function.** Choose this when a single function needs parameters that match its schema exactly.

```python
{
    "name": "search_flights",
    "strict": True,
    "input_schema": {
        "type": "object",
        "properties": {
            "destination": {"type": "string"},
            "departure_date": {"type": "string", "format": "date"},
            "passengers": {"type": "integer", "enum": [1, 2, 3, 4, 5, 6, 7, 8, 9, 10]},
        },
        "required": ["destination", "departure_date"],
        "additionalProperties": False,
    },
}
```

**Pattern B: several validated tools.** Choose this for a task with multiple steps, such as planning a trip. List a flight tool and a hotel tool together, and repeat the strict setup on each. The hotel tool looks like this:

```python
{
    "name": "search_hotels",
    "strict": True,
    "input_schema": {
        "type": "object",
        "properties": {
            "city": {"type": "string"},
            "check_in": {"type": "string", "format": "date"},
            "guests": {"type": "integer", "enum": [1, 2, 3, 4]},
        },
        "required": ["city", "check_in"],
        "additionalProperties": False,
    },
}
```

| | Pattern A | Pattern B |
|---|---|---|
| Entries in `tools` | One | Several |
| `"strict": True` | On the tool | On every tool |
| `required` and `additionalProperties` | One set | One set per tool |

**A caution for both.** A strict call can still miss its schema or name a client tool that isn't in the request. On models later than Claude 5.5, the result can be a response with fewer tool calls than expected and no error. An agent that counts on one flight call and one hotel call should check which calls arrived.